**Assuming our webhook endpoint is perfectly healthy, are there Enterprise Frontier Safeguards changes we still won't hear about?**

Yes, three kinds. Anthropic sends no `user_profile.program_status_updated` event in these cases:

* A customer's status becomes `pending` because you marked that customer for Enterprise Frontier Safeguards (EFS).
* A user profile without EFS approval is declined.
* A user profile is deleted.

An endpoint that works flawlessly still receives nothing for these, so they need a scheduled check. The status is in `programs.efs` on the profile that `GET /v1/user_profiles/{id}` returns. The decline case matters most during onboarding: a flow that waits only for an event never learns that a customer without approval was declined.